The compaction block returns to the Claude API as an assistant message at the front of `messages`. After a compaction (beta, header `compact-2026-09-04`) that leaves some turns unsummarized, the next request orders its history as block, kept turn, new `user` message. In Python, where `summary` is the compaction response for `history[:2]`:

```python
history = [
    {"role": "assistant", "content": summary.content},
    *history[2:],
    {"role": "user", "content": "Which day should the release go out?"},
]
```

The kept messages go back unchanged and the summarized ones are not sent again, which thinking in kept turns depends on for models with preserved thinking such as Claude Fable 5.1.